An analyst at a furniture retailer wants to split search traffic into queries that mention the company's name and queries that don't. His script combines several conditions and groupings, and the request to Google comes back as invalid.

Repairing invalid API requests is the stated purpose of gsc-api-filter-compatibility. The skill belongs to GSC (Search Console) Optimizer - Automations.app, a plugin of 12 Google Search Console skills listed in the Claude marketplace. Per the listing, it validates Search Analytics filter operators, dimension grouping, search appearance, branded classification and advanced search scope compatibility. The analyst's request involves at least three of those areas: the operators in his filters, the dimensions he groups by and the branded classification he is after. He adds the plugin with the "Add to Claude" button on its marketplace page, then uses this skill to validate and repair the rejected request.